**Within a computer use batch action, does it matter which block gets my `cache_control` marker? First, last, `tool_use`, `tool_result`?**

The position makes no difference. For the Claude API's computer use and browser use toolsets, a marker on any of the turn's member `tool_use` or `tool_result` blocks is accepted, and it takes effect at the end of that batch action.

The number of markers does matter. Several markers in one batch act as a single breakpoint, yet each one still counts toward the request's limit of four breakpoints. Two markers in the same batch spend two of your four and give you one breakpoint. Use at most one marker in any turn.